Every Fable, Opus, Sonnet and Haiku model that takes a mid-conversation effort change on the Claude API also takes it on one AWS offering, while the Claude Mythos models are left off. The covered models are Claude Haiku 5.5, Claude Sonnet 5.5 and 5.6, Claude Opus 5, 5.5 and 5.6, and Claude Fable 5.1 and 5.2. The feature is per-message effort, a Messages API beta that uses a `system` message to set the new level, and the offering is Claude Platform on AWS.